`scv.tl.velocity_graph` is the scvelo function that the scvi-tools skill's veloVI reference, in Anthropic's bio-research plugin, runs before plotting veloVI velocity. After it, `scv.pl.velocity_embedding_stream` draws streamlines on the UMAP and `scv.pl.velocity_embedding` draws arrows for individual cells. All three calls select the veloVI results with `vkey="veloVI_velocity"`.

```python
scv.tl.velocity_graph(adata, vkey="veloVI_velocity")

scv.pl.velocity_embedding_stream(
    adata,
    basis="umap",
    vkey="veloVI_velocity",
    color="cell_type"
)

scv.pl.velocity_embedding(
    adata,
    basis="umap",
    vkey="veloVI_velocity",
    arrow_length=3,
    arrow_size=2,
    color="cell_type"
)
```